**How does an MCP App widget track siblings and decide it's outdated?**

Each widget keeps a `peers` Map keyed by `instanceId`, stores every sibling's `BroadcastChannel` message in it, and then recomputes its own `superseded` flag and re-renders. One younger sibling is enough to supersede it. In TypeScript:

```ts
const peers = new Map<string, { orderKey: number; seq?: number; instanceId: string }>();

function recompute() {
  superseded = [...peers.values()].some(isYounger);
  render();
}

// inside channel.onmessage, with msg = ev.data
peers.set(msg.instanceId, msg);
recompute();
```

`isYounger` is your comparison function. It checks `orderKey` (the server's `createdAt`), then `seq`, then the instance ID. `render()` is your function that updates the UI. The siblings exist because Claude mounts a separate iframe each time it calls the tool that renders the MCP App.